Last week a medical writer's enrollment calculation worked. This week, after the endpoint was revised, the script failed, and last week's results are still in the project folder. He worries that the old numbers will end up in the new draft.

The clinical-trial-protocol skill from Anthropic's life-sciences repository addresses this directly. When the sample size calculation was not performed, Claude is told not to use a `waypoints/02_sample_size_calculation.json` left from an earlier run.

Three substitutions follow. Wherever later instructions use the calculation results or that file, Claude uses the enrollment target from similar trials instead. Wherever they report the calculation as completed or the file as created, Claude says that the calculation was not performed. It also sets `sample_size_calculated` to false. The same steps apply to non-inferiority designs, for which the calculator is not run.